**Why do hung MCP calls on my TypeScript worker die after roughly 60 seconds? I thought the limit was 325.**

*Self-hosted sandbox on Claude Managed Agents, wrapped MCP server, and I haven't set a timeout on the MCP client.*

The 325-second figure is the worker's tool call limit, which is what ends such a call in the Python and Go SDKs. TypeScript has a different backstop. With the TypeScript SDK's self-hosted worker in Claude Managed Agents (beta) and no timeout set on the MCP client, the MCP SDK's default request timeout is what catches a hung call to a wrapped MCP server.

That default fires after about a minute, and the call then becomes an error tool result. What you're seeing is the expected behavior for TypeScript.